**Select an organization** is skipped for anyone who belongs to exactly one Claude Platform organization. The screen is where a person picks the Claude organization to link during approval for Linked billing, a Claude API beta that bills a developer's app's usage to that organization. When memberships are counted, an organization that has only a Claude subscription isn't treated as a Claude Platform organization.